**Why examples work in a Claude prompt**

Examples in a prompt for Claude, meaning sample inputs paired with ideal outputs, are powerful because they show rather than tell. The prompt writer does not have to describe every nuance of the wanted result, because an example demonstrates it directly. This has two effects. The prompt becomes more reliable, and Claude is helped to understand complex requirements that may be difficult to explain in words alone. A sarcastic tweet paired with the label "Negative" is one such demonstration in a sentiment classification prompt.